Up to 262144 characters of rubric can be supplied as text when a deployment defines an outcome through the Anthropic Terraform provider. Markdown is accepted, as is plain text, and the grader reads whichever is given as freeform text. This limit applies to `content`, found under `rubric.text` in a `user_define_outcome` entry of the `initial_events` list on `anthropic_beta_deployment`.

```terraform
user_define_outcome = {
  rubric = { text = { content = "- All orders appear\n- Totals are correct" } }
}
```